# Migration log: a Claude API integration that needed a second workspace

This log follows a shared, unattended service with no identity provider as it leaves a legacy workspace key. It calls `claude-opus-5-6` through the Python SDK.

**Entry 1, key type.** The workload belongs to the team, so we chose a service account key. None of our service accounts fit. An organization admin made one on the Claude Console's Service accounts page (`platform.claude.com/keys/service-accounts`) and added it to the workspace.

**Entry 2, creation.** We asked the admin for the key, as developers do for service account keys. Ordinarily the replacement is scoped to the workspace of the old key. This service now has to work in two workspaces, which is the exception, so the key is scoped to the organization.

**Entry 3, deployment.** We searched for every spot that read the old key and found the `ANTHROPIC_API_KEY` environment variable and one secrets manager entry. Both now hold the new key. An organization-scoped key also requires each Claude API request to name a workspace in the `anthropic-workspace-id` header:

```python
client = Anthropic()  # reads ANTHROPIC_API_KEY

message = client.messages.create(
    model="claude-opus-5-6",
    max_tokens=1024,
    messages=[{"role": "user", "content": "Hello, Claude"}],
    extra_headers={"anthropic-workspace-id": "wrkspc_01AbCdEfGhJkLmNpQrStUvWx"},
)
```

Without the header, the API answers with a 400 `invalid_request_error`. Admin API requests are different: they refuse the header, so it stays off them.

**Entry 4, retirement.** The workspace key was left untouched through entries 1 to 3. Type, creation and deployment come first, and retiring the old key is the last of the four steps.